To build a library of good prompts, a developer at a translation agency copies `user` messages from cloud Cowork sessions and displays them as the translators' exact words. One translator objects that her entry contains sentences she never wrote.

This can happen in any remote session, meaning a session returned by the Compliance API's remote session endpoints for Claude Enterprise organizations. Anthropic's servers can add text meant for Claude to a `user` message. The transcript handles that text in two ways: part of it is left out, and what remains is not always marked as added. A `user` message may therefore be neither the person's verbatim input nor everything Claude was given. The prompt library should let authors confirm entries before publishing them, since the developer cannot count on a marker to separate added text from typed text.